competitive-analysis is a skill in the financial-analysis plugin of Anthropic's Claude for Financial Services. It is triggered with the slash command `/competitive-analysis` and covers competitive landscape and market positioning. The same plugin also contains skill-creator, which is a guide for creating new skills. Unlike competitive-analysis, skill-creator is listed without any slash command in the anthropics/financial-services repository.